The `anthropic-beta` and `Authorization` headers each carry a requirement when a forward proxy intercepts TLS for MCP tunnels in Claude Enterprise. `anthropic-beta` must pass unchanged in the setup component's requests to `api.anthropic.com`. `Authorization` must stay out of the proxy's logs. You also choose what the proxy inspects, either exempting the tunnel client or inspecting all connections, and both header rules hold under either choice.